Eight tools make up one legal connector in the Claude marketplace. Three of the names begin with `list_`: `list_contracts`, `list_deals` and `list_thread_messages`. Two mention uploads: `upload_document` and `confirm_upload`. The remaining three are `start_deal`, `reply_to_thread` and `download_contract`. This tool set belongs to the General Legal connector, which connects Claude to the attorneys of the law firm General Legal.